**Laptop slept for an hour, script lost its in-memory list of running workflows. How do I get that picture back?**

List the session's past events and rebuild from those. In Claude Managed Agents (beta), a new stream connection delivers only events emitted after it opened, so it won't replay the hour you missed, and no endpoint lists workflow runs (executions of the multi-agent programs that the agent writes).

Filter the listing with `types`, one entry per event type, such as `workflow_run.created` and `workflow_run.status_ended`. The filter is `types[]` in curl, `--type` in the CLI and `Types` in C# and Go. Results are paged: pass each response's `next_page` as `page` (`--page` in the CLI, `Page` in C# and Go), and stop when `next_page` is `null` or missing. In Python that empty value is `None`.